Firing many large list requests in parallel adds load to a self-hosted Claude Managed Agents server, and a loaded server can hold each one for up to 60 seconds before returning `529`. You can ease the pressure by sending fewer requests at a time or asking for smaller pages. For a request that has already failed, the delay to observe before trying again is in the `retry-after-ms` header.